The Claude Tag Notion connector becomes available differently in new and existing threads. In a channel where the connector is on, a new thread picks it up on its own, with no extra step. A thread that already exists does not work that way: there, a user has to ask Claude to use the service by name, which in this case means naming Notion.